More than 200 countries and territories make up the insurance industry's reach, and a compliance layer was built with that span in mind. It sits alongside three others: smart apps, workflow orchestration that gets decisions to the right people, and document intelligence. Together these four layers form Assure, the orchestration platform from DXC Technology that Anthropic's customer case study describes.